The Loopio plugin lets users refine answers in Claude and save them to Loopio project entries directly from Claude. Loopio's Claude Marketplace listing places this under the heading "Respond Easily" and introduces it with the phrase "Meet your experts where they are." The plugin connects Claude to Loopio, an AI-powered RFP (request for proposal) and proposal response platform, and works only with an active Loopio subscription.